**Our Claude API settings file lists `claude-haiku-4-5` and `claude-sonnet-4-6` side by side. Same pattern, so same kind of name?**

The pattern matches, but they are two different kinds of name.

- `claude-haiku-4-5` is a convenience alias, a short name that the Claude API accepts for a Claude 4.5 model. It resolves to the most recent dated snapshot of that minor version. Dated snapshot IDs for Claude Haiku 4.5 look like `claude-haiku-4-5-20251001`.
- `claude-sonnet-4-6` resolves to nothing else. It is the model ID of Claude Sonnet 4.6 and is the snapshot itself, as dateless IDs are for the 4.6 generation and later.

So only the Sonnet entry in your file names a fixed snapshot. The Haiku entry follows whichever dated Claude Haiku 4.5 snapshot is newest.